`stream` and `send`, both under `client.beta.sessions.events` in the Python SDK, are called in a fixed order when you follow a Claude Managed Agents (beta) session from your message to the agent's answer. `stream(session_id)` opens the session's event stream and goes first. `send(session_id, events=[...])` delivers the `user.message` and goes second, inside the `with` block, before you iterate over events.

```python
with client.beta.sessions.events.stream(session_id) as stream:
    client.beta.sessions.events.send(
        session_id,
        events=[
            {
                "type": "user.message",
                "content": [
                    {"type": "text", "text": "Review the files in /contracts."},
                ],
            },
        ],
    )
    for event in stream:
        print(event.type)
```